At most 50 resources are listed by ID when the Claude Compliance API activity feed reports what a departed organization member still has shared. The cap applies to four lists combined: `skill_ids`, `plugin_ids`, `claude_chat_ids` and `claude_project_ids`. A member with more still-shared resources than that can show a `resource_count` larger than the IDs present. Check `truncated` before treating the record as complete, since true signals missing IDs or counts that hit their limit. The record is the `org_user_shares_retained` activity, available through GET `/v1/compliance/activities`.